The investment banking plugin is an add-on in the open-source financial services plugin set for Cowork, a mode of the Claude Desktop app. It drafts CIMs (confidential information memorandums), teasers, and process letters. Beyond drafting, it builds buyer lists, runs merger models, and creates strip profiles. Because it builds on the financial analysis core plugin, the core should be installed first. AI-generated financial analysis should always be reviewed by a qualified professional before use in decision-making.